An operations analyst at a logistics company has a slide listing five handoff steps as bullet points and another listing quarterly figures as plain text. Her habit is to draw boxes and arrows by hand and paste in screenshots of charts, which nobody can edit afterward.

Claude for PowerPoint, the add-in for Pro, Max, Team, and Enterprise plans, can convert bullets into diagrams and into native PowerPoint charts, which are editable directly and are not static images. For the first slide she asks, "Turn these bullets into a process flow diagram." For the second she asks, "Create a bar chart comparing Q1 to Q4 performance." When the material she needs sits outside the deck, the add-in can also pull in external context through connectors.